Jun runs an online quiz night and has written a Linux bot to host it. Players type answers into the chat, and his companion app sends custom signals such as "buzzed in" between participants. The bot can send both kinds of message, but it never sees anything arriving.

Incoming messages in the Zoom Video SDK for Linux come through delegate callbacks, methods that you implement and the SDK calls when an event occurs. The Zoom plugin in anthropics/knowledge-work-plugins names two that fit his case. Chat messages arrive when he implements `onChatNewMessageNotify()`. Commands, the custom messages sent between participants over the command channel with `sendCommand`, arrive when he implements `onCommandReceived()`. Jun adds the first callback to read typed answers and the second to catch the buzzer signals.